**Q: New to this. Could someone show me an actual JSON body that a Claude Desktop bootstrap server might return?**

A bootstrap server is your HTTPS endpoint that returns a user's Claude Desktop configuration. This example uses the flat format, in which the managed-configuration key names sit at the top level:

```json
{
  "inferenceProvider": "gateway",
  "inferenceGatewayBaseUrl": "https://llm-gateway.example.corp",
  "inferenceCredentialKind": "interactive",
  "inferenceModels": ["claude-opus-5", "claude-sonnet-5"],
  "managedMcpServers": [{ "name": "internal-tools", "url": "https://mcp.example.corp/sse", "transport": "sse" }],
  "allowedEgressHosts": ["*.example.corp", "pypi.org"],
  "otlpResourceAttributes": { "user.email": "alice@example.corp", "team": "trading" },
  "expiresAt": 1778700000
}
```

It names a gateway as the inference provider, lists two models, adds one remote MCP server over `sse`, sets an egress allowlist, and supplies OpenTelemetry attributes for the user and team. Send it with `200 OK` and `Content-Type: application/json`.